**Q: When approving a Connector Request via the Claude API, do I approve each waiting member separately and then turn the connector on?**

No, one call does both. The Approve Connector Request endpoint, part of the Claude API's beta Organization endpoints, works on the organization's Connector Request for a single directory connector:

```
POST /v1/organizations/connector_requests/{directory_connector_id}/approve
```

It enables that connector for the organization, and it approves every member who is waiting on it. The path identifies the directory connector rather than an individual member, and the approval reaches all of the waiting members at once.